An admin who needs to know what a Claude Enterprise organization has spent over a month, quarter, or year can look it up inside the account. The same view breaks that total down by model and also covers the organization's usage of Claude. It is found in Analytics and is called the Analytics dashboard.